Priya runs infrastructure for a logistics company and already keeps its cloud setup in Terraform. The analysts have written a folder of instructions for Claude on how to write SQL, and she wants that folder managed in the same reviewed configuration.

The Anthropic Terraform provider, which is in public beta and lives in the GitHub repository anthropics/terraform-provider-anthropic, has a resource for this named `anthropic_beta_skill`. It manages a Claude skill, which is a directory of files with a `SKILL.md` at its root. `anthropic_beta_skill` is the beta version of the `anthropic_skill` resource. Priya declares the analysts' files like this:

```terraform
resource "anthropic_beta_skill" "example_beta_skill" {
  display_name = "House SQL style"

  file {
    path    = "sql-style/SKILL.md"
    content = <<-EOT
      ---
      name: sql-style
      description: Write SQL that follows the team's house style.
      ---

      Lowercase keywords, one clause per line, CTEs over nested subqueries.
    EOT
  }
}
```